**No matches and differing files as ordinary outcomes**

Finding nothing is a legitimate result for a search, and `grep`, `egrep`, `fgrep`, `rg`, `findstr` and `git grep` report it by exiting with code 1. Likewise, `git diff` exits with 1 to say the files differ. Claude Code's preview PowerShell tool is able to treat that code from these commands as normal rather than as a failure, though a search embedded in a longer command, like `rg foo | Out-Null`, can still surface an error.